Fast mode, the faster inference configuration for Opus 5.5 on the Claude API, cut both median (p50) and 90th-percentile (p90) task latency by 53% to 59% in the Claude Cookbook's latency eval of November 2, 2026. The reduction held at low, medium and high effort, and accuracy did not change significantly. Cost per task about doubled. At medium effort, p50 fell from 6.2s to 2.8s while cost rose from $0.0377 to $0.0766 per task. Latency varies with service conditions, so other runs may differ.